**Which event starts the 28-day clock?**

*Is it the day we turned on EFS for the workspace, or something else?*

It is the request. In Enterprise Frontier Safeguards (EFS, in beta), the retention period for Sealed Safety Data is counted from the time you send the request, and it runs for up to 28 days. Sealed Safety Data means the prompts, responses, and model reasoning that Anthropic encrypts in its own format and writes to a bucket in your cloud account. The day you enabled EFS isn't the starting point. A request sent on the 1st of a month and another sent on the 10th have different starting points, so their retention periods are counted from different dates.